Priyanka's team runs Claude Code sessions on self-hosted runners. The sessions need a public documentation site and an issue tracker that requires a login, and she is looking for the place to list them.

For traffic through the self-hosted Agent Proxy (public beta), hosts are allowed in a Claude Tag bundle that applies to the runners' sessions. She adds each host according to whether it needs a sign-in:

- The issue tracker needs one, so it gets a credential.
- The documentation site doesn't, so it gets a **Domain** entry.

She leaves out the Anthropic API's host and the Anthropic hosts that are allowed by default, since these are the exceptions. If she wants the tracker credential's value to stay on the proxy's side, she uses a secret reference.